PDF processing at least twice as fast as before is the production result that Anthropic's customer story reports for the cloud security company Wiz. The comparison is with the original Python implementation, pypdf, which Wiz had been running inside a resource-intensive sandbox. That sandboxed setup was replaced in full, and its successor reached production within days. The successor is the Go library that Wiz produced by migrating pypdf with Claude Code.